**Deciding on a pending request for a higher spend limit**

Approving or denying a pending request for a higher spend limit is done in the Claude API with a `POST` to `/v1/organizations/spend_limit_increase_requests/{spend_limit_increase_request_id}` followed by `/approve` or `/deny`. A `GET` on that path without a suffix retrieves the request itself. Requests can be found with `GET /v1/organizations/spend_limit_increase_requests`, which orders them most recent first and is titled List Spend Limit Increase Requests in the beta Organization reference.